**Scope for listing scheduled meetings in Zoom Revenue Accelerator?**

Use `zra:read:list_conversations` or `zra:read:list_conversations:admin`. The List scheduled meetings endpoint has no meeting-specific scope in the granular-scopes reference that ships with the Zoom plugin in Anthropic's knowledge-work-plugins repository. The reference places the endpoint under its ScheduleMeetings group but assigns it the conversation-listing scopes, the same pair shown for List conversations. Searching for a `zra:` scope with "meeting" in its name would miss it. One scope, in either its plain or `:admin` form, is listed for both List conversations and List scheduled meetings in Zoom Revenue Accelerator.